**Q: Our Claude Enterprise MCP tunnel has several routes. Must the server certificate name every one, or is a wildcard allowed?**

Either form passes. A server certificate that you issue has to show each route's hostname, or the wildcard for your tunnel domain, as a `DNS:` entry.

To see what the certificate lists, run this with OpenSSL 3 in the directory that holds `tls.crt`:

```bash
openssl x509 -in tls.crt -noout -ext subjectAltName
```

Read the `DNS:` entries in the output against your routes. If a route's hostname is absent and the wildcard isn't there either, the hostname check fails, and you need to issue a server certificate that passes before you deploy.